**Skip-auth variables in Claude Code**

`CLAUDE_CODE_SKIP_BEDROCK_AUTH`, `CLAUDE_CODE_SKIP_VERTEX_AUTH`, and `CLAUDE_CODE_SKIP_ANTHROPIC_AWS_AUTH` tell Claude Code not to sign requests with the cloud provider's credentials. They belong in setups where Claude Code reaches Amazon Bedrock, Google Cloud's Agent Platform, or Claude Platform on AWS through an LLM gateway, meaning a proxy your organization operates in front of the model provider. Signing is skipped because the gateway holds those credentials. Set the one that matches your provider to `1`; for Agent Platform, that looks like this in Bash or Zsh:

```bash
export CLAUDE_CODE_SKIP_VERTEX_AUTH=1
```